Players of an online chess trainer can ask why a move was bad. The app forwards each question to Claude Opus 5.6 on the Claude API with no setup at all, and the developer finds the replies generic: correct enough, but nothing like a coach talking to a beginner.

Giving Claude a role addresses this. A role is a statement of who Claude is in the application, and it goes in the system prompt, the text supplied apart from the user's messages. For current Claude models, including Claude 4.6 and later models and Claude Haiku 4.5, setting a role there focuses Claude's behavior and tone for the use case. Even a single sentence makes a difference, so the developer starts with one:

```text
You are a patient chess coach who explains mistakes to beginners.
```